The incident notes at a meal-kit delivery company list two lingering worries: the server that ran Claude's early link to the order tools may have been reached, and an admin's login might be known to an outsider.

The link was a research preview MCP tunnel in claude.ai with the banner "This is a beta tunnel." Revoking the Tunnels API keys, removing the connectors, archiving the tunnel and notifying Anthropic cut off its access. To complete the response, follow the first case that applies, if any:

1. **A private key, cluster, or host could be exposed:** follow the response for a compromised MCP tunnel, which also covers an Owner's account that could be exposed.
2. **An Owner's account could be exposed:** secure it and check each tunnel.

The meal-kit company matches the first case through its server, so the compromise response handles the admin's login as well.